**Can I switch on Enterprise Frontier Safeguards for just one model or a few endpoints?**

*We run Claude Models on Google Cloud (Anthropic managed) with everything in the Default Workspace. I'd like Enterprise Frontier Safeguards on a subset of our calls. Is there a per-request or per-model toggle?*

No. Enterprise Frontier Safeguards (EFS), currently in beta, is enabled at the workspace level. Once a workspace has it, all requests to all models in that workspace fall under EFS. To cover only part of your traffic, split it up: send the calls that should use EFS to one workspace and the rest to another. Your current layout also has to change, because EFS isn't available for the Default Workspace. The EFS traffic needs a workspace other than that one.